A platform team at an online furniture marketplace routes all outbound API calls through a gateway that tags each path with its data handling status. They are adding a catalog-cleanup agent and need to know which paths get which tag.

Claude Managed Agents (beta) is not eligible for Zero Data Retention (ZDR) and not eligible for HIPAA. That status applies to these endpoints:

```
/v1/agents
/v1/sessions
/v1/environments
```

An agent defines the model, system prompt, tools, MCP servers and skills. An environment configures where sessions run, and a session is a running agent instance. The team tags all three paths the same way, not only the sessions path. The ZDR status has one exception, self-hosted Managed Agents under Legacy ZDR, while the HIPAA status applies to all Managed Agents sub-features.